Changing effort for background sessions that are already dispatched became possible through settings in Claude Code v2.1.203. Earlier releases locked in the value at dispatch time, so a later edit did not affect the session. The newer behavior applies to sessions whose effort was inherited from the `effortLevel` setting, and it concerns the sessions listed in the research-preview agent view.